`POST /credentials/{credential_id}`, under `https://api.anthropic.com/v1/organizations/claude_tag/bundles/{bundle_id}`, updates a Claude Tag Bundle credential, and a secret sent in its `auth` object replaces the stored one. This way of rotating a secret depends on the credential not being read-only. Someone's change in claude.ai can make it read-only, including when the credential was originally added through the Claude Tag API. From then on the update returns `400` with `credential_read_only`, and the API can't rotate the secret. The Claude Tag API is in beta and is available to Claude Enterprise organizations only.